After setting up PulseAudio for Zoom's Video SDK on Linux, a developer needs to know whether it is up, which audio devices exist, and what the Zoom config contains. These commands answer those questions in that order:

```bash
pulseaudio --check && echo "Running" || echo "Not running"

pactl list sinks short
pactl list sources short

cat ~/.config/zoomus.conf
```

They come from the verification part of the PulseAudio guide in the Zoom plugin's video-sdk skill, in the anthropics/knowledge-work-plugins GitHub repository.